**When Claude Code's security review features launched, they were open to every Claude Code user and not some limited group, weren't they?**

Yes. At the August 6, 2025 announcement, Anthropic said that both features were available for all Claude Code users. That covered the `/security-review` command, which runs a security analysis from the terminal, and the security review GitHub action, which reviews new pull requests. To start, Anthropic told users of the command to update Claude Code to the latest version, and it directed users of the GitHub action to the documentation for step-by-step installation and configuration instructions.